Once a quarter, a DevOps engineer copies his company's Claude API keys into a spreadsheet to spot stale ones and ones that never run out. The Admin API lets a Python script (`anthropic>=1.1.0`, admin credential required) do this audit. It walks the active keys and checks `created_at` for age and `expires_at` for a missing expiry:

```python
from datetime import UTC, datetime

MAX_KEY_AGE_DAYS = 90
now = datetime.now(UTC)
for key in client.beta.organization.api_keys.list(status="active", limit=1000):
    old = (now - key.created_at).days > MAX_KEY_AGE_DAYS
    no_expiry = key.expires_at is None
    where = key.scope.workspace_id if key.scope.type == "workspace" else "(organization)"
    if old or no_expiry:
        print(key.name, key.partial_key_hint or "-", where)
```

The 90-day threshold comes from the Claude Cookbook example and is the script's own setting. Each key's `name`, `partial_key_hint`, and `scope` help him identify it. A flag alone is no reason to deactivate, since a key without expiry may be serving production traffic.